**How do I make the advisor's replies shorter? Lowering `max_tokens` did nothing.**

You probably lowered the top-level one. In a Messages API request that uses the beta advisor tool, the request's `max_tokens` applies only to output from the executor, the model that carries out the task. It doesn't bound the advisor model's sub-inference. A task budget applied to the executor won't help either, since advisor tokens don't draw from it.

To cap advisor output directly, set `max_tokens` on the advisor tool definition, the entry in `tools` with `"type": "advisor_20260301"`. For sizing, advisor output is typically 1,400 to 1,800 tokens including thinking. Managed Agents differs: there you set `advisor` in the agent's `multiagent` block, which has no `max_tokens` option.